Lena is a data analyst who heard that Claude in her company's Slack can now read files from an S3 bucket. To try it quietly, she sends `@Claude` a direct message asking it to list the bucket. Claude reports HTTP 403, with a reason beginning:

```text
request blocked: federated connections work only in agent sessions
```

The reason text tells her where the request came from. Claude Tag returns this 403 when the call is made from a personal session, and a direct message with `@Claude` is one. The company's AWS role connection is a federated connection, which Claude uses only in agent sessions such as a Slack channel. Lena should ask again in a new thread in a channel where the AWS connection applies.